Claude Science is, in the words of Anthropic's Claude Science product guide, "the surface built for scientists." The guide uses "surface" for each Claude product through which a team works with Claude, and it places Claude Science among several that serve life sciences teams. The other Claude products, such as Claude Chat, Claude Cowork, Claude Code, Claude for Microsoft 365 and Claude Platform, cover the document, software and enterprise work that surrounds a team's scientific discovery. According to the guide, most life sciences organizations deploy more than one surface.